A freelance developer, Kwame, is adding a signal indicator to a Windows meeting app and needs to know how many levels it should be able to show. In the Zoom Meeting SDK for Windows, all connection quality methods return one enum type, `ConnectionQuality`, which has seven values. The service quality example in the Zoom plugin of Anthropic's knowledge-work-plugins repository lists them in this order:

```cpp
enum ConnectionQuality {
    Conn_Quality_Unknown,    // Unknown connection status
    Conn_Quality_Very_Bad,   // Very poor quality
    Conn_Quality_Bad,        // Poor quality
    Conn_Quality_Not_Good,   // Not good quality
    Conn_Quality_Normal,     // Normal quality
    Conn_Quality_Good,       // Good quality
    Conn_Quality_Excellent,  // Excellent quality
};
```

The first value means that the connection status is unknown, and the other six run from very poor up to excellent. Because video, audio and screen share checks all return this same type, Kwame can write one mapping from value to indicator and reuse it for all three.